The Skill upload size limit on the Claude API is 30 MB for a custom Agent Skill. Two details define how it is measured: all of the Skill's files are added together, and they are counted uncompressed. That total covers `SKILL.md` and every supporting script or resource in the bundle. A Skill may be uploaded as a zip archive or as individual file objects, and the total has to stay under 30 MB uncompressed either way.